**Q: My worry is that Claude will flag invoices using some generic idea of bad billing. Our block-billing rule is quite specific. How do I make it use ours?**

Name your own guidelines as the standard. In Claude Cowork, put the outside counsel billing guidelines in the working folder and include this wording in the review prompt:

```
Flag entries that are off-pattern against our billing guidelines
```

The phrase "off-pattern against our billing guidelines" is what does the work. It means that each flag comes from one of your company's rules, such as your block-billing rule or your staffing rule, and not from a textbook one.